To check a TypeScript file for type mistakes in Claude Code, a user can ask Claude to "check for type errors in this file". Similar requests cover navigation: "find all references to this variable" and "go to the definition of this function". All three are usage examples for a TypeScript/JavaScript language server plugin that must be installed first, listed on claude.com as TypeScript LSP.